**Briefing: the Browser Use plugin for Claude**

Browser Use is a plugin in the Claude plugin marketplace, listed at claude.com/marketplace/plugins/browser-use. The listing opens with a one-line statement of purpose: "Give Claude a real browser — your Chrome or a Browser Use Cloud browser."

**Which browser.** Two options are named. One is the user's own Chrome. The other is a Browser Use Cloud browser. In both cases the listing describes what Claude receives as a real browser.

**When it applies.** The listing sets a broad scope, telling users to reach for the plugin "whenever a task involves a website or web app." Both kinds of destination count, so a task on an ordinary site and a task inside a web application fall equally within the stated purpose.

**Named uses.** According to the listing, the plugin is meant for six kinds of work:

1. Browsing
2. Scraping and data extraction, meaning the collection of information from web pages
3. Filling forms
4. Testing sites
5. Taking screenshots
6. Automating web workflows

**Other details on the page.** The marketplace entry includes a "View source" link for the plugin's source, and it has shown an install count of 930.

The scope and the list of uses above are the listing's own description of what Browser Use is for.